A finance analyst is drafting next quarter's forecast for a team that builds on the Claude API, and he needs per-model rates for his spreadsheet. A developer points him to the table in the Claude Cookbook notebook "Cost Optimization on the Claude API", published August 9, 2026, which gives dollars per million tokens:

| Model | Input | Output |
|---|---|---|
| `claude-fable-5` | $10.00 | $50.00 |
| `claude-opus-5` | $5.00 | $25.00 |
| `claude-sonnet-5` | $2.00 | $10.00 |
| `claude-haiku-4-5` | $1.00 | $5.00 |

At those rates, one million input tokens plus one million output tokens on `claude-opus-5` come to $30. The analyst should date the figures in his spreadsheet. They are a hardcoded snapshot of list prices at the time of writing, and per-token rates can change as new models ship or introductory pricing expires.